**Finance is asking how much Claude credit we have left on Claude Platform on AWS and when to top up. Where's the balance?**

No balance exists, and there is nothing to top up. Claude Platform on AWS bills through AWS Marketplace, with usage measured in Claude Consumption Units (CCUs). A CCU is a unit for denominating what you used, not a prepaid credit, and no CCU commitment is attached to it.

Tell finance that usage is metered every hour and invoiced once a month in arrears, meaning after it has been consumed. The charge arrives on the company's AWS bill. AWS Cost Explorer shows the aggregated CCU line item, and the **Cost** page in the Claude Console breaks costs down by model and workspace.